Thirty days without a connection from Claude Desktop is how long its helper can wait on a remote machine before stopping and ending the Claude Code processes under it. On Linux, an administrator can make them end sooner, after a time of their choosing. Organizations whose users have Claude accounts can use this too, even though the guide covering it targets third-party providers. The control is a limit on how long the processes run with no connection.